Keeping watch over a store means knowing what needs attention today and understanding what changed. For the first need, a digest arrives daily with order exceptions, slow movers, and low stock among its items. For the second, an operator can learn the reason a metric shifted, the segment behind it, and the pace against a comparable period. Queries from the optional analysis delegate are read-only and bounded by a budget for time and size. These abilities belong to the merchant agent in the open-source Claude for commerce blueprint.